**Q: I keep hearing that training leaves quirks in AI models, but I've never noticed any. How would I see them in my own work?**

Claude Academy's course on AI capabilities and limitations offers an exercise for this. Pick a task that you have already run through AI and where you have a clear sense of what a good output looks like. Prompt it as you normally would and save the output. Then run the task again with slight variations and watch what changes: open with a wrong assumption to check for sycophancy, or compare a reply's length with and without a one-sentence limit to check for verbosity. An optional variation probes a gray area for over-caution. Afterward, ask which of these training fingerprints showed most clearly.